A gym owner or staff member who wants to ask Claude about leads, member check-ins, bookings or the gym itself, and a gym member who wants to ask about their own training, are both served by one entry in the Claude marketplace. That entry is the Movena plugin, whose listing opens with the line "Connect Claude to Movena."